**Q: I authored an MCP proposal back when they were GitHub Issues. I assume I have to convert it to a file or it stops counting?**

A: You don't need to convert anything. SEP-1850, the Model Context Protocol process proposal created 2025-11-20 that introduced the file-based workflow, says existing issue-based SEPs (MCP proposals) remain valid with no migration. Historical GitHub Issue links continue to work as well.

Maintainers may backfill historical SEPs into the `seps/` directory for archival purposes, but that step is optional. The guidance for new work differs: future SEPs should reference the file locations in `seps/`. SEP-1850 has Final status and is preserved as a historical record of the accepted design, so later changes aren't reflected in it.